**Troubleshooting Sign in with Claude (beta)**

These entries cover using a Claude account to sign in to third-party apps.

**"No account needed" or "Continue with Claude" is missing when connecting an app to Claude.** Only some apps offer it, on the web and in Claude Desktop. It won't show in Claude Mobile, in an Enterprise organization, or when the app first needs a setup detail such as a region. An app already in your connectors list, even an unfinished connection, must be removed and connected again. The app's login page may still have a "Sign in with Claude" button you can use.

**Claude asks you to log in although you already are.** This can happen before the approval page. Confirm the address is auth.claude.com, then log in with Google or your email address.

**The approval page appears at each sign-in.** That is expected.

| Message | Response |
|---|---|
| "Can't sign in to (app)" | The app restricts who can sign in. Switch accounts or contact the app's team. |
| "(App) is in testing" | Sign-in is limited to the app's test users. Contact the app's team. |
| "This link has expired or was already used" | Return to the app and begin again. |
| "Invalid OAuth request" | Restart from the app; contact its team if it recurs. |
| "Sign in again to continue" | Log in to Claude again. |
| "Your organization requires single sign-on (SSO)" | Use your organization's SSO to log in. |
| "Authorization failed" or "Couldn't verify your browser" | Restart from the app once; contact Claude support if it recurs. |

**The app reports failure after you approved.** Retry or use another of the app's login options, and contact its team if the failure persists.